A safety trainer at a shipping company needs the same onboarding material for crews who speak Spanish, Polish and Vietnamese. New hires should get a brief, friendly version as a printable file, while supervisors want a detailed slide deck as a presentation file.

The Gamma plugin's listing in the Claude marketplace speaks to each of those needs. According to the listing, Gamma works in 60+ languages, though it does not name them, so she would need to confirm her three. It also says users can control tone and detail level, which fits a light version for new hires and a fuller one for supervisors. For files, the listing names two export formats, PDF and PPTX, matching the handout and the deck. The listing adds that all of this happens without the user leaving their workflow in Claude.